Each row returned by a payments startup's article index has three columns: a link, a headline and a body. The Go engineer building the startup's integration helper wants to pass all three to Claude without inventing a labelled text format such as "URL: ... HEADING: ...".

The Claude API's `search_result` block, which carries text the developer retrieved, already has places for them. In the Anthropic Go SDK, `anthropic.SearchResultBlockParam` takes four fields. `Source` is a string such as a URL. `Title` is a string such as `"Authentication"`. `Content` holds the retrieved text as a slice of text blocks. `Citations` holds the citation config. The link maps to `Source`, the headline to `Title` and the body to `Content`.

```go
anthropic.ContentBlockParamUnion{OfSearchResult: &anthropic.SearchResultBlockParam{
    Source:    "https://docs.example.com/auth",
    Title:     "Authentication",
    Content:   []anthropic.TextBlockParam{{Text: "Send the API key in the Authorization header."}},
    Citations: anthropic.CitationsConfigParam{Enabled: anthropic.Bool(true)},
}}
```